A developer building a first prototype on the Claude API, and later growing it into a routine production workload, can stay on the same service tier throughout. Those requests are prioritized alongside everyone else's and receive best-effort availability. The tier with that behavior is called Standard, and it is the default for all API requests. It belongs to the service tiers feature, which Anthropic labels legacy.